# Code Review: A Skill Version Cleanup Script for Microsoft Foundry

The script under review calls the Claude API's beta Delete Skill Version endpoint on Microsoft Foundry:

```bash
[ ${#SKILL_ID} -eq $EXPECTED_LENGTH ] || exit 1
curl https://$ANTHROPIC_FOUNDRY_RESOURCE.services.ai.azure.com/anthropic/v1/skills/$SKILL_ID/versions/$VERSION \
    -X DELETE \
    -H 'anthropic-version: 2026-10-21' \
    -H "Authorization: Bearer $ANTHROPIC_FOUNDRY_API_KEY" > /dev/null
```

**Comment 1: drop the length check.** `SKILL_ID` fills the `skill_id` path parameter, the skill's unique identifier. IDs may change in both format and length over time, so this test could one day reject a valid skill.

**Comment 2: change the authentication header.** The Foundry request passes its key in a header named `api-key`, with the value of `ANTHROPIC_FOUNDRY_API_KEY`. Please replace the `Authorization` line with it.

**Comment 3: keep the response body.** Sending output to `/dev/null` hides the result. On success the endpoint returns a `BetaDeletedSkillVersion` object, whose example 200 response holds `id`, `skill_version_id` and `"type": "skill_version_deleted"`. On failure, the value at `error.details.error_code` may be `organization_on_hold` or `claude_code_key_creator_not_member`. Each of those arrives with HTTP status 400, and the general HTTP errors can occur as well. The script should print or log the body.

The URL, the method and the version header are already correct. With the three changes applied, the call becomes:

```bash
curl https://$ANTHROPIC_FOUNDRY_RESOURCE.services.ai.azure.com/anthropic/v1/skills/$SKILL_ID/versions/$VERSION \
    -X DELETE \
    -H 'anthropic-version: 2026-10-21' \
    -H "api-key: $ANTHROPIC_FOUNDRY_API_KEY"
```